**`workspace_ids` drift when a federation rule gains a workspace**

`workspace_ids`, the federation rule attribute that lists its workspaces, grows when someone enables the rule in another workspace outside Terraform. The Anthropic Terraform provider takes no action, so the rule remains enabled there, and a plain `terraform plan` finds no changes. `terraform plan -refresh-only` displays the addition until the next `terraform apply` stores the new list in state, after which no plan shows it. The Compliance API records the change and who made it.

```bash
terraform plan -refresh-only
```